Support for more complex schemas arrived with the general availability (GA) release that Anthropic reported in an update dated February 4, 2026. That release applied natively on the Claude Developer Platform and in Amazon Bedrock, and the models listed were Claude Sonnet 4.5, Claude Opus 4.5 and Claude Haiku 4.5. The feature that reached GA was structured outputs, Anthropic's way of making API responses match a developer's JSON schemas or tool definitions.